How a custom detekt rule for the Anthropic SDK for Java is tested depends on one annotation. If the rule is marked `@RequiresTypeResolution`, the test should call `compileAndLintWithContext(env, ...)`. Every new rule added to the `anthropic-java-detekt-rules` module in anthropics/anthropic-sdk-java needs a test as part of being added, and the file where that test goes is `AnthropicRulesTest.kt`.